**Q: Why am I getting a 400 when I add a workspace to a telemetry destination that covers everything?**

A Claude API telemetry destination whose `workspaces.type` is `all` keeps no workspace list, so there is nothing to add to. The beta endpoint Add a Telemetry Destination Workspace, `POST /v1/organizations/telemetry_destinations/{destination_id}/workspaces/{workspace_id}`, answers with 400 for such a destination. The endpoint works on destinations that do have a list, where `include` sends a listed workspace's spans to the destination and `exclude` stops them. If you want an `all` destination to cover a different set of workspaces, update the destination's `workspaces` instead of calling the add endpoint.